**I'm nervous about checking on my Claude message batch over and over in a loop. Could repeated checks mess something up or restart the job?**

Repeated checks are an intended use. The Retrieve a Message Batch endpoint in the Claude API, `GET /v1/messages/batches/{message_batch_id}`, is idempotent, which means that making the same request many times has the same effect as making it once. It can be used to poll for a Message Batch's completion.

A polling loop calls the endpoint with your batch ID and reads the `MessageBatch` object it returns. That object includes a `processing_status` field, which can show a value such as `"in_progress"`. When you want the output itself, make a separate request to the URL in the response's `results_url` field.